# Worked example: a first Claude Code project for API latency

Priya wants to keep one API under its latency target and expects a steady flow of related tasks, so she tries Claude Code Projects (public beta) for the first time.

**Creating it.** She opens claude.ai/code/projects/browse, selects **New project**, fills in the dialog with the API's repository attached, and clicks **Create project**. In the desktop app she would have started from **Projects** in the Code tab's left sidebar, its **More** menu, or the tabs of **Your library**. The project covers that one stream of work.

**Claude's opening turn.** Since this is her first project and she hasn't sent a message, Claude takes a turn of its own right away, and that turn uses her plan. Sending a message first would have prevented it. In this turn Claude may start one thread that explores the repository and proposes next steps, provided the project has a repository it can read. It may also post **Setup recommendations**: repositories to add and scheduled tasks to create. Each recommendation is on by default, so Priya turns off those she doesn't want before clicking **Update setup**. She could also ignore them and describe work herself.

**Sending work.** She pastes a list of tasks, and Claude starts threads. Each thread is a separate session with its own context window that handles one piece of work and reports to the project conversation when done. The cloud threads work on their own branches and open pull requests where the work calls for one.

**Checking back.** The Overview pane shows all threads together by state, such as working, waiting on you, and ready for review.